**Why archived sessions are missing from a session list**

Archived Managed Agents sessions do not appear in a plain call to `GET /v1/sessions`, because the Claude API's beta List Sessions endpoint leaves them out unless asked. If a session seems absent from the results and it has been archived, repeat the request with the boolean query parameter `include_archived` set to true. Omitting the parameter is the same as sending false.

```
GET /v1/sessions?include_archived=true
```